Priya maintains a Claude Code plugin called `my-plugin` for her platform team, and its `agents/` folder has grown to twenty loose Markdown files. Each file defines a subagent, a separate assistant with its own instructions and context window that Claude can delegate a task to. She wants to group them by purpose but fears that moved files will stop loading.

Subfolders are safe to use. Claude Code loads plugin agent files recursively from `agents/`. It builds each agent's scoped name by joining the plugin name, every subfolder name, and the file name with colons:

```text
my-plugin/
└── agents/
    └── review/
        └── security.md    loads as my-plugin:review:security
```

Two settings change that name: a frontmatter `name` replaces the file-name part, and a file listed in the manifest's `agents` field loads without subfolder names. After moving the files, Priya runs `/reload-plugins` or starts a new session.